Model safety was an important factor when the healthcare AI company Qualified Health decided to build its patient-identification platform on Claude, according to the company's own account. The reasoning, as quoted in Anthropic's customer story, was that "Safety is non-negotiable in healthcare" and that Anthropic "has been a clear leader in building models with strong safety foundations." Both statements came from Justin Norden, MD, the physician and computer scientist who co-founded Qualified Health.